# What can this bot reach?

Hana inherited the automation at a publishing company and keeps a spreadsheet guessing which teams' areas each machine identity can use. She wants the real answer.

The Claude Admin API reports it directly. For a service account (a non-human organization member used by CI jobs and backend services), the Python SDK at version 1.1.0 or later lists every workspace membership:

```python
for m in client.beta.organization.service_accounts.workspaces.list(service_account.id):
    print(m.workspace_id, m.workspace_role, "implicit" if m.implicit else "explicit")
```

Each entry carries `workspace_id`, `workspace_role` and an `implicit` flag, which separates memberships the account holds automatically from ones that were granted. Hana's client needs an `org:admin` OAuth token, since Admin API keys are rejected on service account endpoints. A grant made seconds ago can take a moment to show up, so a missing row right after a change doesn't mean the grant failed.